**Where does `enroll_end_user` go in the request?**

*Claude API, creating an enrollment link. Top-level `type`, or nested?*

Nested: the body field is `action.type`. The endpoint is `POST /v1/user_profiles/{id}/action_urls`, with the end customer's user profile ID in the path. It returns a link to Anthropic's Verification Portal. In the Python SDK, the ID is the first argument and `action` is a dictionary:

```python
client = anthropic.Anthropic()

action_url = client.user_profiles.action_urls.create(
    "uprof_011CZkZCu8hGbp5mYRQgUmz9",
    action={"type": "enroll_end_user"},
)

print(action_url.url)
```

The link itself is in `action_url.url`. Claude Platform on AWS uses `POST /v1/user_profiles/{id}/enrollment_url` instead, and `action_urls` isn't available on Microsoft Foundry.